**What counts as a good task to hand to Claude Cowork, and how do we tell if it went well?**

The ideal Claude Cowork task ends in a deliverable: a document, a financial model, a research memo, or a formatted report. Success has two parts. The user got the output they expected, and it arrived in the form they needed. A financial model delivered as a loose summary, when the person wanted the model itself, misses the second part. For anyone running training, this sets the goal of the enablement program, which is to move people from chatting to creating. Build sessions around tasks with a concrete output that the user can inspect afterward.